# Correct the advice: four wrong answers from a team chat

Each tip about Anthropic's Verification Portal below contains a mistake. The correction follows it.

**"It says 'You have view-only access here', so switch to the other organization, where the button shows up."**
A view-only user has no **Link account** button, and changing organizations to find one creates a link that the user can't move afterward. An admin of all the organizations linked to yours in the portal should link the account, or Anthropic support can be contacted.

**"Verification failed only means a check is overdue. The account is linked."**
On the **Linked accounts** page, **Verification failed** means that the cloud account isn't linked yet. Open it and click **Retry verification**.

**"Keep relinking the Azure subscription until it goes through."**
For a subscription that was verified but not linked, relinking is limited, and it's ruled out if your own customers use Claude through your product. For everyone else, "No Claude usage found in Microsoft Foundry for this subscription" justifies a new link after deploying a Claude model where none was deployed. With a model already there, contact the account team. "Claude usage in this subscription is already linked somewhere else" allows one more attempt, and a repeat goes to the account team.

**"After Refresh says 'Couldn't verify access', copy the project number from the page."**
A Google Cloud project is entered by its project ID, not the listed number. Click **Link account** on the **Linked accounts** page, enter the same account, run the setup shown, click **I've granted access**, and then click **Verify**. The access may have been removed, never set up, or set up in a way that the portal no longer accepts.